Creating, listing and irreversibly archiving Claude Platform workspaces needs no special admin client in Python. The standard Anthropic SDK client does it, reading an Admin API key from `ANTHROPIC_API_KEY`:

```python
import anthropic

client = anthropic.Anthropic()
workspace = client.organization.workspaces.create(name="Production")
print(workspace.id, workspace.name)
```

A PHP developer reaches the same Admin API endpoints with `$client->organization->workspaces`. In Java or Rust the path is a pair of method calls, `client.organization().workspaces()`, and in C# or Go it is capitalized as `client.Organization.Workspaces`. Python's form, which offers `.create`, `.list` and `.archive`, is `client.organization.workspaces`.